**Q: To save tokens I shorten earlier messages in long conversations, and I send the model's thinking back each turn. That was my pattern on Claude Haiku 4.5. Any catch on Claude Haiku 5.5?**

Yes. Claude Haiku 5.5 has what is called preserved thinking: when you replay thinking blocks from previous responses, editing earlier turns of the conversation invalidates those blocks. Shortening an old message is an edit to an earlier turn, so the thinking blocks you send back are no longer valid afterward. This is one of the breaking changes for code written for Claude Haiku 4.5, so your trimming logic needs review before you migrate. If you want replayed thinking blocks to stay valid on Claude Haiku 5.5, leave the earlier turns unchanged.